A finance operations lead uploads a large export that turns out to have many problems. She fears a wall of text, but she also does not want issues hidden from her without notice. The tres-report-analyzer skill in the TRES Finance plugin for Claude Code gives Claude two limits for its findings summary of a TRES Finance XLSX report. The total response should stay under 500 words, unless the user asks for more detail. When there are many findings, Claude is to prioritize the top 5 and mention "N more items" that the user can ask about, where N stands for the number left over. The lead therefore gets the five highest-priority findings along with a count of the rest. If she wants the remaining items or a longer explanation, she can ask, and the 500-word limit no longer applies to that request.